**Which key can read Claude Academy enrollments**

Before a script can pull members' Claude Academy course progress from the Claude API, it needs the right credential. The beta List Academy Enrollments endpoint (`GET /v1/organizations/academy/enrollments`) is open to Claude Enterprise organizations without HIPAA readiness enabled, and it is closed to Claude Platform (Claude Console) organizations. Two things have to be true of the key that the script sends: it is an Admin API key, and it carries the scope named `read:academy`. The request passes that key as a bearer token:

```bash
-H "Authorization: Bearer $ANTHROPIC_API_KEY"
```